**Q: What does the output look like after Claude compiles a written policy in the Cookbook content moderation pipeline? A list of rules?**

It contains a list of rules plus two other parts. In the Claude Cookbook guide "Content policy enforcement with Claude", a compiled ruleset is one JSON document with three top-level keys:

```json
{
  "derived_fields": {},
  "rules": [],
  "uncompilable": []
}
```

`derived_fields` holds the LLM-judged booleans that the compiler needed, meaning yes/no questions answered by the model because no existing schema field covered the clause. `rules` holds the machine-checkable rules that the engine applies. `uncompilable` lists the policy clauses that map to no field and no judgment. Those clauses are surfaced rather than dropped, so you can see which parts of the written policy have no rule behind them.